Three runs from one repository can present three different subjects to Anthropic when they authenticate to the Claude API through Workload Identity Federation. A push to main gives `repo:your-org/your-repo:ref:refs/heads/main`. A pull-request run gives `repo:your-org/your-repo:pull_request`. An environment-gated deployment gives `repo:your-org/your-repo:environment:<name>`, with the environment's name at the end. The owner and repository portion stays constant while the ending follows the trigger. All of these strings are values of the `sub` claim in the GitHub Actions identity token.